Ivan is writing a migration tool that moves a folder of recordings into Zoom. He would like to know whether a file must go in a single request or whether he can send it in parts.

The Zoom Revenue Accelerator API supports both. The Revenue Accelerator reference in the Zoom plugin, a partner-built Claude plugin in the anthropics/knowledge-work-plugins repository, lists three upload operations:

```
POST /zra/files
POST /zra/files/multipart
POST /zra/files/multipart/upload_events
```

POST `/zra/files` uploads a file under the operation ID `UploadZraFile`. For multipart uploads the work is divided between two endpoints: POST `/zra/files/multipart` uploads a multipart file, and POST `/zra/files/multipart/upload_events` initiates and completes a multipart upload (`InitiateAndCompleteAMultipartUpload`). All three sit under the Conversations tag. Ivan avoids `/iq/files` and its multipart paths, since the reference marks them deprecated.